**Q: How does my company sign up for Enterprise Data Controls? Is there a separate place to go for Enterprise Frontier Safeguards?**

Both come from the same place. An eligible enterprise organization on Claude Platform gets them by accepting the terms on the Programs page of the Claude Console, at platform.claude.com/settings/programs. Read up on what getting access changes before you accept.

Enterprise Data Controls lets you turn off Anthropic Human Review on Anthropic-managed storage, and Enterprise Frontier Safeguards lets you bring your own storage and do your own review. Note that Enterprise Data Controls is in beta on Claude Platform. It's available under your agreement with Anthropic, such as the Internal use only terms, the Commercial Terms of Service, and the Service Specific Terms.